**Questions and answers: joining the conversation on MCP Apps**

*What is the MCP Apps Working Group for?*
It is the body that defines, evolves, and maintains the official extension for interactive user interfaces over the Model Context Protocol (MCP). It oversees the specification, SDK, reference implementations, security model, conformance work, and guidance, with the aim that apps behave safely and consistently on independent MCP hosts.

*Who leads it?*
There are three Leads: Ido Salomon of MCP-UI, Liad Yosef of MCP-UI / Ora, and Olivier Chafik of Anthropic.

*Who else is a member?*
Anton Pidkuiko (Anthropic), Max Stoiber (OpenAI), and Dominic Farolino (Google) hold the level of WG Member, where WG stands for Working Group.

*Who approves a new WG Member?*
That decision rests with WG Member sponsors.

*What can the Leads decide alone?*
Meeting logistics and scheduling, and the prioritization of proposals within the group, are autonomous Lead decisions. Triage and closure of in-scope SEPs (MCP proposals) are also autonomous, on the condition that the rationale is documented.

*When does the group meet?*
The Working Session is tri-weekly, on Wednesday at 08:00 Pacific, and lasts 60 minutes. Its purposes are specification review, roadmap discussion, and feedback on apps and hosts.

*How do I find meetings and notes?*
Look on the MCP community calendar for the `#mcp-apps-wg` tag. Agendas and notes are kept in a public agenda document that the calendar entries link to.

*Is there a chat channel?*
The group uses `#mcp-apps-wg` on Discord.